A scheduled or CI job's account holds two sign-ins when an Enterprise Admin Console organization uses in-app Google, Workforce Identity, or Entra ID sign-in for Claude Code: one to the organization and one to the cloud provider. Timing decides whether the second survives a renewal. Running `claude auth login` with the same Claude account before the organization sign-in ends keeps the in-app sign-in. Renewing after the end means repeating the in-app sign-in, which is done in the job's account with `/login` in Claude Code.